Picking up a half-finished clinical trial protocol, rather than starting over, depends on a saved record of which steps are done. That record is the `completed_steps` array in `waypoints/intervention_metadata.json`. If the file is present, the metadata is loaded and work continues at the first step not yet finished; if it is absent, the run opens at Step 0. This check is the first action in the full workflow of the clinical-trial-protocol-skill in Anthropic's anthropics/life-sciences repository.